Connectors in Claude Cowork let it work directly with a user's systems, and the user controls permissions and access. They are set up by navigating to Customize → Connectors in Cowork. For a finance task such as intercompany reconciliation, examples include NetSuite, Microsoft 365 and Google Drive.